Marta runs a research assistant for a small architecture practice, and its conversations with Claude grow long. Before switching models, she wants to check which ways of managing the conversation's context the new model supports.

The Claude Models API reports this in the `ContextManagementCapability` object. It has a `supported` boolean of its own and one field for each of three context management strategies:

- `clear_thinking_20251015`
- `clear_tool_uses_20250919`
- `compact_20260112`

Each strategy field says whether the model supports that strategy. Its value is either a `CapabilitySupport` object, which holds a single `supported` boolean, or null. Marta's check therefore has to handle null first and only then read `supported` inside the field, since any of the three strategy fields may come back as null.